A checklist at a hotel-housekeeping software vendor has one line for its AWS organization policy exception: "Verified by the connection test." The engineer signing it off wonders whether a passing result really covers every caller.

It doesn't. For customer-owned storage on Amazon S3, the Enterprise Frontier Safeguards (beta) feature that uses a bucket in your own cloud account, Anthropic's calls come from IAM roles whose names begin with `anthropic-storage-broker-` or `anthropic-review-broker-`. **Test setup**, the Claude Console's check of the setup, never tries the `review` role. A pass therefore doesn't show that the exception covers roles starting with `anthropic-review-broker-`.

The engineer should add a second checklist line and read the exception directly, confirming that it allows `sts:AssumeRole` and `sts:SetSourceIdentity` from both prefixes. Anthropic has seen **Test setup** pass only with the account-wide exception.